**Q: I've hired for years and always figured a polished resume from a good school signals a stronger worker. Does the hiring-screener skill work on that assumption?**

It rejects that assumption. The hiring-screener skill in Anthropic's small-business plugin calls this mistake the "prestige proxy." Its position is that school name, resume polish and job-title inflation all track money and schooling far more than they track competence in the work. It adds that in the trades particularly, the best candidate frequently has the worst-looking document. The skill's example of the error is ranking a tidy two-page resume from a well-known company above a one-page list from a small shop without comparing what each person actually did.